**Someone apparently moved us from a JIT provisioning mode to a SCIM one. Can the activity feed confirm the old and new setting?**

It can, through the Claude Compliance API activity `org_sso_provisioning_mode_changed`, which records a change to the organization's SSO provisioning mode. `previous_mode` holds the mode before the change and `new_mode` the mode after it. Example values are "LOGIN_ONLY", "JIT_PERMISSIVE", "JIT_ADVANCED", "SCIM_PERMISSIVE" and "SCIM_ADVANCED". Both fields are optional strings that may be null, and those five values are examples, so avoid code that rejects anything else. The `actor` field shows who made the change. Filter for these events like this:

```
GET /v1/compliance/activities?activity_types[]=org_sso_provisioning_mode_changed
```